Two questions settle most permission choices in the Claude Managed Agents beta. First, does a person need to approve every single call to the tool? If so, the right policy is `always_ask`, since server evaluation may let a call through unapproved. If not, server evaluation suits most tools, and its checks carry no charge when Claude Managed Agents is Anthropic-hosted. That server-determined policy is named `auto`.